An e-learning platform restarts its quiz-generation pods on a schedule, assuming that a running process would keep using whichever identity token it read at startup. Those restarts aren't needed for that purpose.

With Workload Identity Federation, the Anthropic SDK trades an identity provider's JWT for a short-lived Claude API access token. It rereads the file named by `ANTHROPIC_IDENTITY_TOKEN_FILE` on every exchange, so a rotated projected token is picked up automatically. Kubernetes service-account tokens, for example, rotate well before their `exp` (expiry) claim.

Point the variable at the token's path and set the other federation variables:

```bash
export ANTHROPIC_IDENTITY_TOKEN_FILE=/var/run/secrets/anthropic.com/token
export ANTHROPIC_FEDERATION_RULE_ID=fdrl_...
export ANTHROPIC_ORGANIZATION_ID=00000000-0000-0000-0000-000000000000
export ANTHROPIC_SERVICE_ACCOUNT_ID=svac_...
export ANTHROPIC_WORKSPACE_ID=wrkspc_...
```

Then construct the client with no arguments. If the tokens carry a `jti` claim, they are single-use by default, so the file must hold a new token before each refresh.